**Decision Guide: Tool Runner or Manual Loop for a Claude Agent?**

A custom-tool agent on the Claude Messages API needs something to repeat the request, tool execution and result cycle. You can use the SDK tool runner (beta), which does it automatically, or write a manual agentic loop. Work through these questions in order.

**1. Which SDK language are you using?** With Rust, use the manual loop. With Python, TypeScript, Java, Go, Ruby, PHP or C#, a beta tool runner exists, so continue.

**2. Does the agent use async tools?** An async tool is a slow tool call that is answered right away with `status: "running"`. The tool runner has no support for these calls, so you have to write the loop yourself.

**3. Must a person approve tool calls?** The manual loop is the recommended home for human-in-the-loop approval. Staying on the runner is still possible: put the check inside the tool's run function and return a "user declined" result in place of executing the action. That technique works in every SDK.

**4. Do you need custom logging or conditional execution?** Both are reasons to choose the manual loop.

**5. None of the above?** Use the tool runner. It is the recommended option over the manual loop and the default for custom-tool agents.

For example, a TypeScript agent that searches a product catalog with no approval step fits the runner. A Rust version of that agent, or one whose report-building tool replies with `status: "running"`, needs a hand-written loop.